**`provider: anthropic`, token exchange and `telemetry.forward_to` through a proxy**

`provider: anthropic` upstreams, Workload Identity Federation token exchange, and `telemetry.forward_to` exports share one proxy behavior on a Claude apps gateway that has `HTTPS_PROXY` set. By default the gateway resolves and checks the host locally, then sends `CONNECT` for the checked IP address through the proxy. A telemetry collector listed in `NO_PROXY` is the exception and is reached directly. When proxy-only egress is active (v2.1.277 or later), the gateway hands the proxy the hostname instead.